**Harbor notes that never reached the agent**

A sailing school keeps local tide and mooring notes in a text file and wants them saved in a Claude Managed Agents memory store. The developer passes the file reference to the `--content` flag of Anthropic's `ant` CLI, and the stored text turns out to be just `@./harbor-notes.txt`.

On `ant beta:memory-stores:memories`, `--content` is a plain scalar flag that sends an `@path` value as written. The CLI swaps such a reference for the file's contents in a stdin body or a structured flag value, so the field moves into a stdin body, quoted:

```yaml
content: "@./harbor-notes.txt"
```

That body should reach `ant` as a heredoc, a here-string or `< file`, so it is ready when the command starts.